Marcus builds an agent host for a marketing agency. Staff connect third-party MCP servers, and his prototype pastes any how-to text those servers supply straight into the model's context. A teammate asks what stops such text from steering the model somewhere harmful.

SEP-2640, the MCP Skills Extension proposal created 2026-04-23, addresses this risk directly. A skill is a directory with a `SKILL.md` of workflow instructions. Its content is instructional text delivered to a model, and that makes it a prompt-injection surface. The extension imposes security requirements for this reason.

Among them, hosts MUST treat MCP-served skill content as untrusted model input, since a connected server does not make its content authoritative. Hosts MUST tag the content with its originating server when it enters model context. They MUST NOT let it cause host-side code execution without explicit per-skill user approval.